A weather-data vendor wants Claude to edit all of its GitHub repositories except a firmware one, which should be readable only. The first attempt is refused, and the developer worries that half of it was applied:

```json
{"repositories": ["acme/*"], "read_only_repositories": ["acme/firmware"]}
```

Nothing was applied. In the Claude Tag API beta, available only to Claude Enterprise organizations, Update Bundle Repositories stores nothing if any entry is refused.

The body fails because a Claude Tag Bundle's read-only list can't name a repository that the write access list covers in the same request, and `acme/*` covers every repository the GitHub App reaches in `acme`. A related rule bars the write access list from holding both `owner/*` and a repository of the same owner. Naming the writable repositories individually, without `acme/firmware`, satisfies both rules.